A consultant is about to record her first change to the Computer Use Demo. Her draft message reads "Added feature", and out of habit she was going to type a plain `git commit`.

Both need changing under the commit guidelines in the demo's CONTRIBUTING.md, in anthropics/claude-quickstarts. The rule on signatures is written in capitals: all commits MUST be signed. The command for that adds the `-S` flag:

```bash
git commit -S
```

The message should be in the present tense, and the guidelines give the contrast directly: "Add feature" not "Added feature". It should also be clear and descriptive, so the consultant should say which feature she is adding. If her change relates to an issue, she references the issue number, which the guidelines ask for when applicable. The signing requirement covers every commit she makes, not only the first.